A build engineer, Amara, is sketching a helper function that glues a hostname, a path, and an identifier together so that her pipeline can start a saved Claude Code job. She is unsure where each piece comes from.

The helper is unnecessary. Her job is a Claude Code routine (a saved prompt, repositories, and connectors in Claude Code on the web), and it is started through the experimental routine fire endpoint. When she adds an API trigger to the routine, the Claude Code web UI gives her the full URL alongside the bearer token. Most integrations store both values as secrets and call the endpoint directly. Amara can save them as `ROUTINE_FIRE_URL` and `ROUTINE_FIRE_TOKEN`, for example, and POST to the stored URL. The token appears only once, so she saves it right away.